**Q: Our staff use regular Claude Desktop, not a third-party inference setup. Can I stop them from signing in with a Claude API account?**

Yes, on Claude Desktop 4.16336.0 or later. Set `deploymentMode` to `1p` in a managed profile. That stops the Claude API account sign-in on devices that use standard Claude Desktop.

The sign-in you are blocking is the **Use your Claude API account** screen. On a device with no Claude Desktop configuration, the standard sign-in screen in version 3.1623.1 or later links to it, and a user can click **Sign in with Claude Console** or enter an API key there. A profile takes effect at the app's next launch, so a running app can still offer and accept the sign-in until then.